The commerce-architecture skill of the commerce-builder Claude Code plugin has a "Do not" list for shopping and merchant agents, and its first entry concerns `tools[]` and the static prompt: neither should vary by request. The static prompt is the one built by `build_static_system` in each role's `prompt.py` in anthropics/commerce-agents. For this rule the skill points to another skill, commerce-prompt-caching.